Monitoring is simpler when a declared use case names the real targets and team, which is why Anthropic's Binder Gauntlet guide tells users to make its template specific. That template excludes toxins, pathogen proteins and patient data, and includes the line "every panel reviewed by a protein scientist before anything is ordered or expressed". The work it describes is in-silico design and screening of de novo miniprotein binders by protein-engineering and computational-biology staff, using open-source design and structure-prediction tools on the organisation's own controlled compute. The text to paste and adapt is in `DECLARED-USE-CASE.md`.